**How to give tokens to a Linked billing customer on the deprecated scope**

This procedure applies to Linked billing, the Claude Platform OAuth beta on the Claude API in which customers pay for your product's Claude usage through their own Claude organization. Use it for a customer who approved only the deprecated scope `org:billing_attribution` and whom you want to have their own OAuth tokens. The Claude Console steps need the Admin role in your Claude organization.

1. Open your OAuth app's **Permissions** tab in the Console. Under **Billing**, turn on `billing:attribution`. Turn on **Offline access** as well.
2. Confirm that the app has a default workspace. Requests made with a customer's own access token run there.
3. Have the customer approve again, and ask for these scopes:

```text
billing:attribution offline_access
```

"Approve again" has a specific meaning. The customer goes through the same approval as on their first link. You use the user profile that they already have, and you don't unlink them beforehand.

Leave `org:billing_attribution` out of the new request. The deprecated scope is valid only when sent alone, so a pushed authorization request that pairs it with `billing:attribution` or with `offline_access` fails with `invalid_scope`. The same error can appear in the few minutes after step 1, before the scope change reaches `auth.claude.com`. In that case, wait and send the request again.

While you're on the **Permissions** tab, treat the deprecated scope with care. The three steps don't include removing `org:billing_attribution`, and removal is permanent: once the scope is gone from the app, you can't add it back.